**Q: All our skills show up as `custom_skill` in Claude Code's OTel events. How do I get real names?**

Set `OTEL_LOG_TOOL_DETAILS=1` before starting Claude Code:

```bash
export OTEL_LOG_TOOL_DETAILS=1
```

Without it, the `skill.name` attribute on `claude_code.skill_activated`, the OpenTelemetry event logged when a skill is invoked, holds the placeholder `"custom_skill"` for user-defined skills and for skills from third-party plugins. The same variable governs ownership details for skills that a plugin provides. `plugin.name` (the owning plugin) and `marketplace.name` (where that plugin was installed from) are included in only two cases: when `OTEL_LOG_TOOL_DETAILS=1` is set, or when the plugin comes from an official marketplace.